**Q: My understanding is that `anthropic_beta_skills` in the Anthropic Terraform provider needs at least a `source` value before it will list anything. Is that the required argument?**

No, nothing is required. The `anthropic_beta_skills` data source, which lists skills, takes three arguments, and all three are optional:

- `betas`, a List of String
- `max_items`, a Number
- `source`, a String

An empty block is therefore valid, and you add arguments only when you need them. This example sets two of the three and leaves `betas` out:

```hcl
data "anthropic_beta_skills" "some" {
  source    = "custom"
  max_items = 10
}
```

The provider is in public beta, so breaking changes to configuration remain possible.